# Reference Card: Claude Managed Agents Endpoints and Their Data Status

Three endpoints fall under the data handling status of Claude Managed Agents, Anthropic's beta agent harness.

| Endpoint | Concept | Zero Data Retention (ZDR) | HIPAA |
| --- | --- | --- | --- |
| `/v1/agents` | Agent: model, system prompt, tools, MCP servers, skills | Not eligible* | Not eligible |
| `/v1/sessions` | Session: a running agent instance doing a task | Not eligible* | Not eligible |
| `/v1/environments` | Environment: configuration for where sessions run | Not eligible* | Not eligible |

\* Except for self-hosted Managed Agents under Legacy ZDR.

**Reading the ZDR column.** The footnote is the only exception. With self-hosted Claude Managed Agents, the customer is the one storing the data.

**Reading the HIPAA column.** These cells carry no footnote. The ineligibility reaches all Managed Agents sub-features, and the product is not currently eligible for HIPAA Business Associate Agreement (BAA) coverage. A related access rule is that cloud and self-hosted sandboxes need an organization without HIPAA readiness enabled.

**The reason behind both columns.** Managed Agents was designed to hold state. Its sessions run for a long time and pick up cleanly after a pause, and conversation history, sandbox state and outputs are kept server-side. That storage is why neither ZDR (outside the self-hosted exception) nor BAA coverage is currently available.